**`@Claude what can you access from this channel?`**

This question is how you check which connections Claude Tag has in a Slack channel. Post it as a message in the channel you plan to work in:

```text
@Claude what can you access from this channel?
```

Use the reply to see whether the channel has what your task needs, such as the GitHub code connection required for fixing bugs. When the channel is missing a connection, an admin can add it.